A hobbyist has written a small tool server for his home weather station. It runs as a process on his laptop and communicates over standard input and output. He wants Claude to call it from an API request but cannot figure out what address to supply.

There is no address to give yet. The MCP connector, a beta Messages API feature for remote Model Context Protocol (MCP) servers, cannot connect directly to local STDIO servers. It requires the server to be publicly exposed through HTTP, and it supports two transports: Streamable HTTP and SSE. To use the connector, the hobbyist needs his weather tools served publicly over one of those transports. He then places that server's URL, which must start with `https://`, in the `url` field of an `mcp_servers` entry.